An interactive-fiction studio has an agent drafting scenes while its backend answers lookups against the game's lore database. A turn ends because of a safety check, the backend delivers a lookup result anyway, and nothing uses it.

The studio runs Claude Managed Agents (beta, header `managed-agents-2026-04-01`) with async tools, where tool calls come from the agent's scripts. A `session.error` event that ends the turn because of a safety check by Anthropic is not a stop. Most stops leave scripts open, but here the server ends the thread's scripts and closes their calls.

For a custom tool like the lore lookup, the server writes a `user.custom_tool_result` with `is_error` set to `true`. A later answer has no effect on that call, so the backend can drop the pending lookup. In a self-hosted sandbox, a worker can still run a closed call, so closing shouldn't be relied on to prevent an action there.